**Does a Claude Tag plugin have to go in a bundle?**

*My understanding was that plugins only reach a Slack channel through a bundle. I want one plugin in one channel. Do I really need a whole bundle for that?*

A bundle isn't required. In Claude Tag, a plugin (a package of skills for a tool or process) can be added to a bundle, which is a named set of connectors, repositories, allowed domains, plugins, and instructions for one kind of work. It can also be added directly to all of Slack, to a workspace, or to a single channel. An Owner or a Claude Tag admin makes these additions; a Claude Tag admin is a member whose custom role includes the **Claude Tag Admin** permission, available on the Enterprise plan. For your case, add the plugin directly to the channel.